Pause is the reversible way to silence a scheduled deployment, the Claude Managed Agents (beta) resource that starts agent sessions on a cron schedule. From the moment of the call, scheduled triggers are suppressed. Sessions that earlier deployment runs already started are left to continue, and the `run` endpoint still accepts manual runs. The deployment's `paused_reason` becomes `{"type": "manual"}` and stays so until an unpause clears it. In the Python SDK:

```python
client.beta.deployments.pause(deployment.id)
```